**Which Python should a script for Claude's sandbox target?**

Python 3.11 is the version to write for when a script is meant to run in Anthropic's sandbox through the Claude API. Shell commands there run on Linux, on x86_64 (AMD64) architecture. The sandbox is a secure containerized environment built for running code and weighted toward Python, and Claude reaches it through the code execution tool, declared in a request with the name `code_execution`.